The propose-then-build approach asks Claude Sonnet 5 to offer design options before it implements anything. It breaks the model's default visual style and puts the choice in the user's hands. Since Claude Sonnet 5 does not accept `temperature`, this is the recommended method for meaningfully different design directions across runs.

```text
Before building, propose 4 distinct visual directions tailored to this brief (each as: bg hex / accent hex / typeface, plus a one-line rationale). Ask the user to pick one, then implement only that direction.
```